"Authentication failed" is all that the logs of a wedding-planner app's itinerary service say. The developer has raised the log level and printed the whole response from inside the kubeadm pod, yet nothing explains why Claude's API refused the credentials.

The pod authenticates through Workload Identity Federation (WIF), which exchanges its projected Kubernetes service account token for an Anthropic access token. A failed exchange can return a `401` `authentication_error` response with the message `Authentication failed`. That response is opaque, so more client-side logging will not reveal the cause.

The deny reason appears in the Claude Console, on the authentication history page at `https://platform.claude.com/keys/workload-identity?tab=history`. On the Kubernetes side, the most common cause is a mismatch in the JWKS, the keys used to validate token signatures. For an issuer registered in `inline` mode, refetch them with `kubectl get --raw /openid/v1/jwks` and update the issuer.